Automated controls are defined by the audit-support skill in Anthropic's finance plugin as controls enforced by IT systems without human intervention. Its examples are system-enforced approval workflows, three-way match automation that blocks payment if PO, receipt and invoice don't match, duplicate payment detection, credit limit enforcement, automated calculations (depreciation, amortization, interest, tax), system-enforced segregation of duties, input validation controls (required fields, format checks, range checks) and automated reconciliation matching.